**The `agent_id` claim of a workload authorization grant**

`agent_id` is set by Anthropic to the ID of the agent that makes the call, for example `agent_011CYm1BLqPXpQRk5khsSXrs`. For an inline agent or an outcome evaluation, the claim holds the ID of the session's agent. It belongs to the Claude Managed Agents workload authorization grant, a short-lived JWT that Anthropic sends to an OAuth authorization server in exchange for an MCP access token. Workload authorization grants are in beta and available by request.